**Claude's cache diagnostics finds no difference between my requests, yet I'm reading zero tokens from cache. How is that possible?**

Matching requests still need a cache entry to read, and here there wasn't one. Cache diagnostics compares the structure of your Messages API request with the one named by `previous_message_id`, regardless of whether the cache hit. On a turn where you passed a real ID, `diagnostics: null` with low or zero `usage.cache_read_input_tokens` means the requests match but no entry was available.

There are two causes to check. The cache entry may have expired before the second request arrived, or the prompt may be shorter than the minimum cacheable length for prompt caching. Look at the time between the requests and at the prompt's size.